# Briefing: onboarding a team to the privacy-legal plugin

**What the setup skill does.** Anthropic's GitHub repository anthropics/claude-for-legal contains the privacy-legal plugin, whose cold-start-interview skill questions the user about their privacy practice. It then writes a CLAUDE.md practice profile drawn from the privacy policy, the data processing agreement (DPA) template and a reference privacy impact assessment (PIA).

**When it applies.** The skill is intended for the first run and for any time CLAUDE.md is missing or has placeholders. Phrases such as "onboard me", "configure privacy" or "set up the privacy plugin" call for it, as does a wish to repeat the interview or re-check integrations.

**File access.** If the working directory is inside a project and not the user's home directory, Claude is told to warn once that the plugin may be project-scoped, meaning it can read files only in that directory. The user must confirm a path before setup proceeds: stay project-scoped and move files into the folder, or pause and reinstall user-scoped following QUICKSTART.md. From the home directory, no warning appears.

**Questions asked only once.** Practice setting, company name, industry, what the company sells, size, jurisdictions, regulators, risk appetite and escalation names belong in a company profile shared across the claude-for-legal plugins and are not asked again once it exists. Playbook positions, review framework, house style and supervision model remain per-plugin questions.

**Integration status.** When probing MCP (Model Context Protocol) connectors, Claude may report ✓ only after a tool call has actually succeeded. Connectors that are configured but untested get ⚪ and a one-line how-to for confirming them. A declaration in `.mcp.json` alone never justifies ✓, since that would mislead users into believing something is wired up when it is not.